The "No guarantee" rule in SEP-2207, a Model Context Protocol (MCP) proposal created on 2026-02-04, says that MCP clients MUST NOT assume they will receive a refresh token. That holds even after a client advertises `refresh_token` in its `grant_types` metadata or requests the `offline_access` scope, which explicitly asks for one. The Authorization Server retains discretion and decides according to its policies. SEP-2207 is preserved as the Final accepted design, while the current MCP specification carries the authoritative requirements.